Standard backend processing of Zoom events is the job that the Zoom plugin for Claude assigns to webhooks when it compares the two server-side delivery methods. A real-time dashboard, or a workload with high-frequency events, points the other way. For those cases, the plugin's guide on retrieving meeting details and subscribing to events names Zoom WebSockets as the best fit.